**Q: Claude API refusals: any way to tell what kind I got?**

Yes, through the refusal category. When a model on Claude Platform declines a request, the refusal has a category, and that category holds one value out of several.

Anthropic's "Refusal categories" reference answers three questions about every value:

- What does this value cover?
- Which models return it?
- How should an application handle it?

The second question matters if your application calls more than one Claude model. Look up which values your models return, then follow the handling guidance for each of those values when you write your refusal logic.